Claude has asked Hana's Ruby inventory bot to run a stock lookup, and she holds the request object. She doesn't know how to get the server to do the work, or how to tell afterwards whether it failed.

With the Ruby `mcp` gem, `call_tool` on a connected `MCP::Client` executes a tool on the Model Context Protocol (MCP) server. It takes the tool's name and arguments from Claude's `Anthropic::Models::ToolUseBlock`, here called `tool_use`:

```ruby
result = @mcp_client.call_tool(name: tool_use.name, arguments: tool_use.input)

is_error = result.dig("result", "isError") == true
tool_result_content = result.dig("result", "content")
```

The Ruby MCP client tutorial reads both values under the `"result"` key with `dig`. The error flag is `"isError"`, and comparing it with `true` yields a plain boolean. The tool's output is under `"content"`. Hana keeps both values to build her reply to Claude.